"Pull last month's production together with the ERP" starts a seven-step run in Claude for Manufacturing:

1. Export files are identified by name and header signature.
2. Timestamps and coverage windows are reported before any join.
3. NetSuite or Infor M3 and any live CMMS connector are pulled for that window.
4. Keys are normalized, with each fired rule logged.
5. Records are joined on part, production work order, sales order, lot and asset.
6. Mismatches are classified and fixes proposed, pending a yes.
7. The dataset and data quality report are emitted.

This is the quick start of Anthropic's `data-consolidate` skill.